A university runs a shared proxy that meters Claude API usage per department by reading the `X-Api-Key` header. The astronomy lab upgrades its SDK and `ant` CLI, and its calls start returning 401 `authentication_error`, although the key is valid.

The header has moved. Claude SDK and `ant` releases that send API version `2026-10-21` by default pass the API key as `Authorization: Bearer`. A proxy or gateway that reads only `X-Api-Key` finds nothing there, and the result is a 401. Microsoft Foundry clients are the exception: they do not send the key as `Authorization: Bearer`.

Issuing a new key would not help, because the credential was never the problem. The fix belongs in the proxy, which has to be changed to read the `Authorization` header. Any other department moving to a release that defaults to `2026-10-21` would otherwise hit the same failure.